**`Anthropic::BaseModel` for structured outputs (Ruby SDK)**

`Anthropic::BaseModel` is the class you inherit from in the Anthropic Ruby SDK to define a structured output model, meaning the shape that Claude's response should follow. Fields are declared with `required` or `optional`, each followed by a name and a type. A field can carry a description through the `doc:` keyword, while a description of the whole class is written as a `doc` call in the class body.

```ruby
class FamousNumber < Anthropic::BaseModel
  required :value, Float
  optional :reason, String, doc: "why is this number mathematically significant?"
end

class Output < Anthropic::BaseModel
  doc "some famous numbers"

  required :numbers, Anthropic::ArrayOf[FamousNumber]
end
```